Updating an older, working storage setup to the newest Terraform file can lock Anthropic out of your Amazon S3 bucket. The risk applies to Enterprise Frontier Safeguards (beta) customer-owned storage whose IAM roles have fixed names like `anthropic-efs-ingest` and which already passed **Test setup** in the Claude Console. An apply of the newer file in that setup's Terraform folder deletes those roles, so change neither the setup nor its storage destination. That newer file, meant for new buckets and the only one to run for them, is the seven-role file from the **Connect storage** dialog.